**Where does the MCP Filesystems Working Group begin? Does it start on resource writes from a blank page?**

It starts from an existing proposal. The first act of the Model Context Protocol (MCP) Filesystems Working Group is to take up SEP-2571, Resource Submission for Agent Coordination, with that proposal's author. The reason is overlap: SEP-2571 already covers create and delete by proposing the methods `resources/create` and `resources/delete`, and both operations are part of the write work that the group has in scope. Those two methods are proposals. SEP-2571 was still open when the charter, last changed on 2026-10-27, was written.